**Three Catalog Skills Compared in Store Manager for Horoshop by MakeBox**

Store Manager for Horoshop by MakeBox, a Claude marketplace plugin for running a Horoshop (Хорошоп) online store from chat, lists three skills that work on the product catalog. They differ in what they start from and in whether they alter the store. The listing says of the plugin as a whole that the seller approves every change.

| Skill | Starting point | Effect on the store |
|---|---|---|
| check-catalog | The existing catalog | None; it audits only |
| import-price-list | A supplier price list, a spreadsheet or a pasted table | Updates prices, stock and new products after approval |
| manage-catalog | Products and categories it finds in the store | Creates products and edits them |

The check-catalog skill inspects and leaves the catalog as it found it. Among the faults it looks for are products that lack photos, a description or SEO (search engine optimization), old prices and discounts that are wrong, prices set to zero, and sold-out products that are still shown.

Outside data is the business of import-price-list. It sets the seller's file or table against the Horoshop catalog, and the updates follow only once they are approved. The phrase "update prices from this file" is one of its listed triggers.

Direct editing belongs to manage-catalog, which finds and edits both products and categories. Besides creating products, it can change names, prices, old prices, discounts, availability or stock per warehouse, images, stickers and SEO.